A travel agency's advisers take video calls on the agency's booking site, and the owner wants a beach photo behind each adviser. The site's developer needs to know how to check that this works, apply the picture, and take it away again.

The feature is the virtual background, and the Zoom Meeting SDK Web Component View offers three methods for it. The Component View skill of the partner-built Zoom plugin in anthropics/knowledge-work-plugins shows them in this order:

```javascript
// Check support
const isSupported = await client.isSupportVirtualBackground();

// Set virtual background
await client.setVirtualBackground(imageUrl);

// Remove virtual background
await client.removeVirtualBackground();
```

`isSupportVirtualBackground()` checks support, so the developer can call it before offering the option. `setVirtualBackground()` takes the image's URL as its argument. `removeVirtualBackground()` takes no argument and removes the background. All three are awaited on the client created by `ZoomMtgEmbedded.createClient()`.